An organization controls, type by type, whether its members can create Dashboards, Motion, Claude Docs, Design systems, Design or Slides. There is one setting for each, and the Claude Compliance API's activity feed records a change to any of them under that setting's own update type. These six are among the Artifact types that Anthropic provides itself, known as built-in Artifact types.